**Browser pane safety model in Claude Desktop**

The Browser pane in Claude Desktop's Code tab uses the same safety model for browsing as the Claude in Chrome extension. Approving a site on a permission card lets Claude use that site, but some actions stay with you. Even on an approved site, Claude won't purchase items, create accounts, or bypass CAPTCHAs without your input.